"Note the discrepancy in a footnote and show your calculation methodology" is the instruction for doubtful cases where a recalculated number disagrees with source data. Likely causes depend on the figure. Excluded data points or different outlier treatment explain a consensus mismatch. A different metric definition, for example last versus next twelve months (LTM vs. NTM) or Revenue versus Net Revenue, explains a multiple mismatch. A projection off by more than 5% points to the base year, the compound annual growth rate or rounding. These are the three red flags in the Pitch Agent pitch-deck skill's `calculation-standards.md` in anthropics/financial-services.